In-house counsel who already have a risk-calibration memo, a reserve-policy document or outside-counsel billing guidelines can avoid answering the full set of risk questions when setting up litigation-legal. They paste the contents or share file paths, and Claude is instructed to pull out severity bands, materiality thresholds and the authority ladder, then ask only about what is missing. Saying 'no' leads to the question-by-question route instead. This opening of Pillar 1 (Risk calibration) follows the "templates-first" approach of the `/cold-start-interview` skill's In-house path in anthropics/claude-for-legal.